Claude Fable 5.2's thinking blocks, which hold its reasoning, can't be read by Claude Fable 5. The reverse works: Claude Fable 5.2 reads blocks from Claude Fable 5, so moving a conversation from `claude-fable-5` onto `claude-fable-5-2` preserves the earlier reasoning. Claude Opus 5.5 shares the limitation. If a router or fallback shifts a conversation from Claude Fable 5.2 to Claude Opus 5.5, the turns after the switch run without Claude Fable 5.2's thinking blocks.